**Q: How long did an exchange hookup take Optiver before AI coding agents, and where did the time go?**

About four weeks. That was the time needed to build one connection's session-management component, the software that handles login, heartbeats, message sequencing and error recovery. According to Anthropic's case study on Optiver, those weeks went to reading the exchange's protocol, building, testing, expert review and exchange certification.

The work repeated from one exchange to the next without being the same. David Gross, Head of Options Technology at Optiver, described it this way: "Most of it felt like work we'd done before, but never quite identically, so the repetition never fully collapsed into reuse."